**The `self-hosted-sandboxes-secrets` secret and deployment**

`self-hosted-sandboxes-secrets` is the Modal secret that the Modal demo in `anthropics/claude-quickstarts` needs before deployment. It is first created with a placeholder webhook secret:

```sh
modal secret create self-hosted-sandboxes-secrets \
    ANTHROPIC_WEBHOOK_SECRET=placeholder \
    ANTHROPIC_ENVIRONMENT_ID='env_...' \
    ANTHROPIC_ENVIRONMENT_KEY='sk-ant-oat...'
modal deploy modal_sandbox_webhook.py
```

The deploy prints a `*.modal.run` URL. That URL is registered in the Console (Manage -> Webhooks) for the event `session.status_run_started`, in the same workspace as the environment. Registration issues a `whsec_...` secret, and the Modal secret is then re-created with that value using `--force`.